**Tanium Cloud and Tanium Atlas: An Overview**

Tanium Cloud is an endpoint security and management product that appears in the Claude Marketplace with the label "Powered by Claude". Its tagline there reads "Real-time visibility and control across every endpoint". An endpoint, in this field, is a device that an organization manages and secures, and the full set of such devices is called the endpoint estate.

The listing's central claim concerns visibility and control. According to it, Tanium gives IT and security operators accurate, real-time visibility and machine-speed control over every endpoint at any scale. One of the stated capabilities is a real-time view of the entire endpoint estate in seconds.

Tanium Atlas is the name of Tanium's AI-powered intelligence layer. The listing describes Atlas as the part that puts this visibility and control in one operator's hands. With natural-language prompts, it says, a single operator can control millions of devices in seconds and drive outcomes in three areas: endpoint management, exposure management and security operations. The listing sums up the effect as giving one person the data, guidance and reach that once took an entire team.

A further claim covers remediation. Tanium Cloud, by the listing's account, can find and fix vulnerabilities, misconfigurations and missing patches autonomously. It presents this as converging IT operations and security on one platform.